**An `off` result that needs no change**

Not every missing server-side review on a Claude Code self-hosted runner (public beta, Team and Enterprise plans) calls for a fix. Claude Tag channel sessions can run without auto mode's review if Anthropic hasn't turned it on for them, and the operator then keeps the setup unchanged. Such a session shows `off reason=set_by_server` or `off reason=anthropic` on its `auto mode server check` line. Outside that case, those reasons mean testing again later and reporting an issue with the session's ID on a repeat. The line needs v2.1.341 or later on runner and session and may be reworded.